An engineer on a language-tutoring service is building an internal form where staff can tweak the tutor agent for a single lesson. He needs to know which inputs the form should offer.

In Claude Managed Agents (beta), per-session changes go in an `agent_with_overrides` object, passed as `agent` when creating a session (an agent instance within an environment). The object takes the agent's `id` and an optional `version`, and leaving `version` out uses the agent's latest version. Five fields can be overridden, in any combination: `model`, `system` (the system prompt, spelled `system_` in the Ruby SDK), `tools`, `mcp_servers`, and `skills`.

This Python SDK call builds on version 1 and swaps only the system prompt:

```python
lesson = client.beta.sessions.create(
    agent={
        "type": "agent_with_overrides",
        "id": agent.id,
        "version": 1,
        "system": "Tutor this learner in beginner Spanish.",
    },
    environment_id=environment.id,
)
```